**Q: Am I right that a Claude Managed Agents agent can write to its memory store by default? And how much can a store hold?**

Yes. A memory store's access is `read_write` by default, so the agent can update the store across runs. Anthropic's launch-your-agent skill calls that the usual choice for state that accumulates, and advises `read_only` only for reference material the agent shouldn't modify. Access is set where the store is attached, in the `resources` array:

```json
"resources":[{"type":"memory_store","memory_store_id":"memstore_...","access":"read_write","instructions":"..."}]
```

Three limits apply to memory stores in Claude Managed Agents: 100kB per memory, 10,000 memories per store, and 8 stores per session.